ZDR, short for zero data retention, is something that some companies building on Claude can offer their own customers, called end customers, on certain models. On the models that the company's terms cover, requests from eligible end customers get ZDR, while requests from everyone else get standard retention. The coverage stops short of the user profiles that the company creates for its end customers. Those profiles aren't covered by ZDR, and Anthropic explains separately what a user profile contains and how Anthropic uses it.